On match day, a fantasy-football assistant must look up player stats before saying anything, so each request obliges Claude to call a tool. The developer's kickoff-time priming call copies that setting and fails. Loosening it from "this tool" to "whichever tool" fails too.

Priming on the Claude API is a prompt cache pre-warm: `max_tokens: 0` makes the API read the prompt, write the cache at the `cache_control` breakpoint and return no content. That request cannot force tool use. Both of these `tool_choice` values are rejected with `invalid_request_error`:

- `{"type":"tool"}`
- `{"type":"any"}`

Leave the forced choice out of the pre-warm. Keep the same tool definitions and system prompt, with `cache_control` on the last block shared with real requests; tools render before system, so a marker on the last system block covers both. Afterwards, `cache_read_input_tokens` on the first real request shows whether the entry was read.